**Hiding "Cooked for 1m 6s" messages in Claude Code**

From January 14, 2026, a user accepting a permission prompt in Claude Code could provide feedback along with the acceptance, an ability introduced in version 2.1.7. The same version served people who did not want to see how long a turn took. Messages like "Cooked for 1m 6s" could be hidden with a new setting named `showTurnDuration`.